**Choosing a Time Window for an Enterprise Search Digest**

The digest command in Anthropic's Enterprise Search plugin summarizes recent activity from a user's connected tools. Its argument hint shows three ways to set the period covered:

```
[--daily | --weekly | --since <date>]
```

**If you are starting the day** and want a summary of mentions and action items, `--daily` fits. It covers the last 24 hours. It is also the default, so running the command with no flag gives the same window.

**If you are reviewing the week's decisions and document updates**, grouped by project, use `--weekly`, which covers the last 7 days. For weekly digests, the skill's notes tell Claude to put significance ahead of completeness and to skip noise.

**If you are catching up after time away** and neither fixed window matches your absence, set a custom range with `--since`. This flag accepts a relative day or a calendar date:

```
--since yesterday
--since Monday
--since 2025-01-20
```

Those three situations are the uses that the digest skill itself lists in its description.

Whichever option you pick, the last lines of the digest let you confirm what was covered. The skill instructs Claude to close with summary stats in this form:

```
---
[X] action items · [Y] decisions · [Z] mentions · [W] doc updates
Across [N] sources · Covering [time range]
```

The first line counts action items, decisions, mentions and document updates. The second reports how many sources contributed and the time range, which can be compared with the flag you supplied.